Before a launch review, the product lead of a construction-estimating app asks a plain question: can the team promise contractors that the flow connecting their Claude accounts will look and work the same next quarter?

The honest answer is no. That flow runs on Claude Platform OAuth, which is a Beta Service, and linked billing is part of it. Beta Service means prerelease software. Anthropic provides it under the developer's agreement with Anthropic, for example the Commercial Terms of Service, together with the Service Specific Terms.

Two warnings belong in the review. Endpoints, parameters and behavior can all change while the beta lasts, so code written against today's flow may need revising. The service also might not be suitable for production use, which the team has to weigh before putting every contractor on it.